**Q: Custom connectors are a paid-only thing, right? I'm on Claude's Free plan and assumed I couldn't plug in my own server.**

That assumption is wrong. A custom connector, meaning a remote Model Context Protocol (MCP) server that you add to Claude by its URL, works on the Free, Pro, Max, Ultra, Team, and Enterprise plans. The Free plan has a limit: you can add one custom connector. Who does the adding depends on the plan. On Free, Pro, Max, and Ultra, you add it to your own account. On Team and Enterprise, an Owner adds it for the organization (on Enterprise, so can a member whose custom role includes managing the organization's libraries), and members connect with their own accounts.